**Q: I copied a working cURL command, changed the hostname to another region, and Claude Platform on AWS now rejects the signature. My keys are fine. What did I miss?**

Most likely the region inside the `--aws-sigv4` value still names the old region. That flag signs the request with AWS SigV4, and its value has the form `aws:amz:<region>:<service>`. The region must match the one in your endpoint URL, and the service name must be `aws-external-anthropic`.

For the hostname `aws-external-anthropic.us-west-2.api.aws`, the matching value is:

```text
aws:amz:us-west-2:aws-external-anthropic
```

The response won't point you to the cause. A mismatched region and a wrong service name both produce a generic signature-rejection error with no specific diagnostic, so compare both parts by eye whenever you see it.